**Can an Okta custom authorization server sit in front of my MCP server and redeem ID-JAGs, or does Okta only issue them?**

It can redeem them. In MCP Enterprise-Managed Authorization, Okta custom authorization servers accept Okta-issued ID-JAGs (Identity Assertion JWT Authorization Grants) through the JWT bearer grant, with Okta for AI Agents.

In that arrangement Okta fills both roles of the flow. The MCP client obtains an ID-JAG from Okta as the enterprise identity provider, then exchanges it for an access token at the custom authorization server's token endpoint using the `urn:ietf:params:oauth:grant-type:jwt-bearer` grant. Two conditions apply to the documented support: the ID-JAGs are ones that Okta issued, and the accepting role comes with Okta for AI Agents.